One endpoint, `https://api.anthropic.com/v1/messages`, serves cURL calls to the Claude Messages API whether they stream or not. Both kinds of call hand over the JSON body with `-d` and carry an identical set of three headers, each given with `-H`: `Content-Type`, `x-api-key` and `anthropic-version`. The non-streaming form looks like this:

```bash
curl https://api.anthropic.com/v1/messages \
  -H "Content-Type: application/json" \
  -H "x-api-key: $ANTHROPIC_API_KEY" \
  -H "anthropic-version: 2026-10-21" \
  -d '{"model":"claude-opus-5-6","max_tokens":16000,"messages":[{"role":"user","content":"Name a prime number"}]}'
```